Under load, Claude Managed Agents may shed some of the `event_delta` fragments that make up a live preview (beta), so the accumulated text can be shorter than the final response. What the client has assembled is still the beginning of the real text. Joined in the order they arrive and grouped by `(event_id, index)`, the fragments form a prefix of the buffered event's `content[index].text`.